Yuki works on a research codebase and wants to react after Claude Code has refused a tool call, signalling that a retry is acceptable. She sets up an LLM evaluation for that moment, but whatever it answers, nothing changes.

She is hooking `PermissionDenied`, the Claude Code event for auto-mode denials. The event supports prompt hooks (`type: "prompt"`), yet `ok: false` from one has no effect, because the denial already happened by the time the hook runs. The only output this event reads is `hookSpecificOutput.retry`, and neither prompt hooks nor agent hooks (`type: "agent"`) can set that field. Yuki needs a command hook instead, a shell command that receives the event's JSON input on stdin, and she has it return `retry` in `hookSpecificOutput`.